An employment lawyer with no HR system hooked up can still track employee leave, because the tracking drops back to a local register. That fallback is one case of a broader design in Anthropic's employment-legal plugin from the claude-for-legal repository: file access alone is enough for core features, and anything that depends on an absent connector shifts to manual work instead of breaking without notice. The optional connectors cover HR information systems such as Workday, BambooHR, Rippling and ADP, document stores such as Google Drive, SharePoint and Box, and Slack.